**Ten attempts, about a minute apart**

Up to 10 checks, spaced roughly 60 seconds apart, is the budget for waiting on a TRES Finance report. Each check reads one of three statuses. A report still `IN_PROGRESS` gets another wait, such as `sleep 60`. One marked `DONE` exposes its presigned download URL in `link`. An `ERROR` shows that the generator refused the inputs, for example over a missing required filter, and calls for reading the message, fixing params and triggering again rather than an unchanged silent retry. This loop is defined in the TRES Finance plugin's `tres-report-create` skill for Claude Code.